**How to upgrade the Anthropic TypeScript Vertex SDK from 0.20.0 to 1.2.0**

Five releases of Anthropic's TypeScript package for Google Vertex lie on this path. Work through them in order.

1. **Decide on tracing (0.21.0, 2026-10-14).** This release gave the client native OpenTelemetry tracing. If your app registers a global tracer provider, the upgraded SDK creates spans with it, and those spans are exported with the rest of your traces. Requests also get trace context headers from the global propagator. To opt out, pass `openTelemetry: false` to the client or set this environment variable:

   ```sh
   ANTHROPIC_OPEN_TELEMETRY=false
   ```

2. **Search for user profile access (0.22.0, 2026-10-20).** The `AnthropicVertex` client doesn't serve the user profile endpoints. This release made it throw an `AnthropicError` when `userProfiles` or `beta.userProfiles` is read. Reading the property is enough to trigger the error, so remove such reads from code that handles a Vertex client.

3. **Test the major version (1.0.0, 2026-10-21).** Support for the new API version 2026-10-21 arrived here, and it was marked as a breaking change. Of the five releases, this was the only one with that label, so run your full test suite at this step.

4. **Pick up message threads (1.1.0, 2026-10-22).** One day after 1.0.0, the package gained API support for message threads.

5. **Finish on 1.2.0 (2026-12-09).** This release added support for importing `package.json` from each package.

If you need message threads but have no reason to import `package.json`, version 1.1.0 already covers that need. Either way, the path runs through the breaking change in 1.0.0.